A legal operations lead skipped two questions while configuring a contract tool and can't remember which ones. Before the commercial-legal plugin (repository anthropics/claude-for-legal) writes her practice profile, the configuration file that its commands read, the cold-start-interview skill has Claude review the interview. Claude lists every question that was skipped or answered with a placeholder, with special attention to the playbook positions, the "one thing" (the team's deal-breaker) and the seed agreements (recent signed contracts). It says: "Before I write your practice profile, here's what's still open: [list]. Want to fill any of these now, or leave them as placeholders?" Then it waits for her decision. The skill forbids writing a profile with silent gaps: each placeholder should be her deliberate choice to skip, not a question that scrolled past.